**Q: A teammate told me I have to write a `CLAUDE.md` by hand before Claude Code knows anything about how our project builds. Is that really the only way?**

No, Claude Code can generate that file for you. Run the `/init` command in your repository:

```
> /init
```

Claude Code scans the project and writes a `CLAUDE.md` file. That file is a summary of three things: the project's build commands, its architecture and its conventions. No configuration is needed to use `/init`. It's the usual first step when you're working in a repository for the first time and want a structured overview of it.